**Is there a dedicated compaction endpoint I poll, or a background job that summarizes my Claude conversation between turns?**

Neither is involved in threshold compaction. This beta feature of the Messages API works within an ordinary request, the same call that produces Claude's reply. You add the `compact_20260112` edit to `context_management.edits`, send the `compact-2026-01-12` beta header, and make requests as usual.

When input tokens reach the threshold you set (150,000 by default), the API summarizes older context partway through that request, puts the summary in a `compaction` block, and then carries on with the response using the compacted context. Because the summary is generated inside that request, the request's `max_tokens` also caps it, and a limit that is too low can cut it off without an error.